**Skills in Claude: saving a launch design process**

A skill in Claude is a set of steps written down for Claude to follow. Marketers can use one to capture how a launch design was made. Once you have pulled material from your sources into a design you're happy with, and followed up with Claude to adjust, review or improve it to your standards, you can save that whole process as a skill. Claude can then apply the same steps the next time you make a launch design.